A help-desk technician is on a call with an accountant whose Ubuntu machine keeps saying `E: Unable to locate package claude-desktop`, even after a package-list refresh. She needs a short checklist for Claude Desktop on Linux (beta).

```bash
sudo cat /etc/apt/sources.list.d/claude-desktop.list
dpkg --print-architecture
sudo apt update
```

The first command should display the `deb` line for Anthropic's apt repository. An empty or missing file means the add-repository step must be repeated. The second should print `amd64` or `arm64`, as the repository has packages for no other architecture. In the third command's output, she looks for errors about `downloads.claude.ai`. A network or key error there shows that the repository was added but couldn't be reached or verified.

When the repository is present and reachable and apt still can't find the package, the remaining route is to install Claude Desktop from a downloaded `.deb` file.